"Needs vault," reads a label in the Claude Console, and a developer prototyping a choir's sheet-music finder starts hunting for credentials he never created. He is attaching the demo server on his laptop to a new agent.

That demo is the sample server from the quickstart for MCP tunnels on Claude Platform (research preview, access by request), which let Claude call a private MCP server. The sample requires no authentication, so **Connect** or **Needs vault** on its card can be ignored. The reason is specific to this sample server.

He selects an environment, clicks **Create session**, and sends:

> Use the hello tool to greet tunnel.

The session should show a tool call followed by its result. `hello` is the one tool the sample defines, and seeing it run and return verifies the tunnel end to end.